Under the key `"violations"`, the JSON reply in Anthropic's batch content moderation example for the Claude API lists every message that contains a violation. It is the object's only top-level key, and its value is an array. Each entry carries `"id"` for the message ID, `"categories"` for the list of violated categories and `"explanation"` for why there's a violation. The prompt requests this format:

```
{
  "violations": [
    {
      "id": <message id>,
      "categories": [list of violated categories],
      "explanation": <Explanation of why there's a violation>
    }
  ]
}
```